**Question:** We set `codeSessionRetentionDays` for Claude Desktop on third-party (3P), but Code sessions on our SSH build servers never get cleaned up. Is the key broken?

**Answer:** It works as designed. On its own, `codeSessionRetentionDays` doesn't touch Code sessions that run on an SSH host or in WSL. An administrator brings them under that period by setting `codeSessionRetentionIncludeSshAndWsl` to `true`, in the same configuration source that holds `codeSessionRetentionDays`. That key needs Claude Desktop 18.19841.0 or later, so update devices first. Be deliberate about turning it on: users see no warning or notice before their sessions go, and the app has no way to bring a deleted session back. If you later want SSH and WSL sessions left alone again, remove `codeSessionRetentionIncludeSshAndWsl` or set it to `false`.